`exp` sets when a Claude Platform OAuth (beta) client assertion expires, and it has an upper bound. The assertion is the JWT that your identity provider issues to authenticate your app, and `iat` records the moment of issue. The distance from `iat` to `exp` must not exceed your issuer's maximum lifetime. By default, that maximum is 1 hour.